**My cleanup script timed out halfway through removing service accounts from a workspace. If I rerun the whole thing, will the ones that already went through throw errors?**

No. In the Claude API, removal through `DELETE /v1/organizations/workspaces/{workspace_id}/service_accounts/{service_account_id}` (Delete Service Account Workspace Member) is idempotent, meaning that repeating the request is harmless. If the membership was already removed, the call still returns 200, so your script can rerun the full list without special handling for accounts that it processed earlier.

Keep two limits in mind. A workspace that is archived returns 400 rather than 200. Also, a 200 for the default workspace doesn't mean the account left it, because deleting the implicit default-workspace membership is a no-op. The calls need an `org:admin` OAuth access token; Admin API keys are not accepted.